**AWS KMS console: editing the policy of an existing key**

The AWS KMS console (https://console.aws.amazon.com/kms) is where an existing key's policy is replaced, for instance to add the workspace condition for Anthropic's customer-managed encryption keys (CMEK). Open the key and click its **Key policy** tab. Click **Switch to policy view** if that option is displayed, followed by **Edit**. Replace the JSON with your key policy and click **Save changes**.